**Triggers for the `aws-amplify` skill**

The `aws-amplify` skill, part of the AWS Amplify plugin on the Claude marketplace, has a description that lists what it triggers on. Two of the listed requests are "deploy to AWS" and "host my app or site on AWS". The trigger list goes on to name React, Next.js, Nuxt, Astro, SvelteKit, Vue and Vite.